Members, invites, groups and custom roles are four resources of the Claude Admin API with different reach. The member and invite endpoints are identical endpoints for Claude Console (Claude Platform) and Claude Enterprise (claude.ai) organizations. Group endpoints and custom-role endpoints exist only for Claude Enterprise, so a Claude Console organization has no access to them. Even for Claude Enterprise, custom roles are read-only: the API can show them but cannot change them.